A museum's digital collections technician, Tomasz, has scripts that turn exhibition catalogues into page images. They depend on PyMuPDF, and he would like another Python library that can take its place and render quickly.

The pdf skill reference in the research agent of Anthropic's claude-agent-sdk-demos repository, the file `REFERENCE.md`, describes a candidate: pypdfium2. It is a Python binding for PDFium, which is Chromium's PDF library. According to the reference, pypdfium2 is excellent for fast PDF rendering and image generation, and it serves as a PyMuPDF replacement. The reference lists its license as Apache/BSD.

Tomasz can begin the way the reference's examples do, by importing the library under a short name and opening a document:

```python
import pypdfium2 as pdfium

pdf = pdfium.PdfDocument("document.pdf")
```